To find out which features across Anthropic's products are currently offered ahead of general availability, you need a list giving each one's name, the category it belongs to and its status. The Claude Help Center keeps such a table, with feature names you can click to learn more, in the article titled "Available beta and research preview features."